**Where does Claude Tag apply the Asana token to requests?**

*I review integrations for our team. With the Claude Tag Asana connector, is the personal access token added to API calls from inside the sandbox?*

No, it's added outside the sandbox. Claude Tag uses a component called the Agent Proxy, which injects the Asana credential at the network boundary. The credential in question is the personal access token that an admin enters in the connector's "Claude's personal access token" field, created from a dedicated Asana seat for Claude. The connector calls Asana's HTTP API, its allowed website is preset to `app.asana.com`, and the proxy supplies the token at the boundary rather than within the sandbox.